**Q: I've run Claude Code with `--dangerously-skip-permissions` for a long time, and older versions still asked before writing to certain folders. Which paths did it stop asking about, and does anything still prompt?**

The bypass widened in two steps. Claude Code 2.1.121 stopped `--dangerously-skip-permissions` from prompting for writes to `.claude/skills/`, `.claude/agents/` and `.claude/commands/`. Version 2.1.126 went further and bypassed prompts for writes to `.claude/`, `.git/`, `.vscode/`, shell config files and other previously protected paths. One category kept its prompt in 2.1.126: catastrophic removal commands still ask first, as a safety net. Under that flag on 2.1.126, then, a write to your Git directory or your shell configuration goes ahead without a prompt.